Mei is building a community site for amateur astronomers and keeps a list of open problems. Members upload observing guides as PDFs, her code needs predictably structured replies, posts need screening, and she tests her prompts by hand. The Advanced Techniques category of the Claude Cookbooks, Anthropic's repository of code and guides for building with Claude, has matching recipes, all in the `misc` folder:

- `pdf_upload_summarization.ipynb` parses PDFs and passes them as text to Claude.
- `building_evals.ipynb` uses Claude to automate the prompt evaluation process.
- `how_to_enable_json_mode.ipynb` is about ensuring consistent JSON output from Claude.
- `building_moderation_filter.ipynb` uses Claude to create a content moderation filter for an application.
- `prompt_caching.ipynb` teaches techniques for efficient prompt caching with Claude.

Four of these line up with Mei's list, and she bookmarks the prompt caching notebook for later.